**Q: How do I tell that claiming a prewarmed spare failed, and did my prompt run or not?**

In the TypeScript Agent SDK, the spare process returned by `prewarm()` (alpha, SDK v0.3.282 or later) has a `claimed` property. Attach a `catch` handler to it to detect a failed claim:

```typescript
spare.claimed.catch((error: Error) => {
  console.error("Claim failed:", error.message);
});
```

The error message tells you what to do next. Unless it starts with `"option_not_applied"`, the prompt you passed to `spare.claim()` didn't run, and you should start that session with the regular `query()` function instead. Check for that prefix before falling back, because a message beginning with `"option_not_applied"` is the exception to the rule that the prompt never ran.